Last month Lena, a bioinformatician, published her variant-filtering skill to her lab's Claude Enterprise organization, and an Owner added it for everyone. A skill saves a pipeline so that colleagues can run the same steps on their own data. This week she tightened a quality threshold in her own skill, yet a colleague across the hall still gets results based on the old value.

This is how publishing works on Claude Team and Enterprise plans. Once a member's skill or plugin has been published to the organization, the member's later edits reach everyone only when the member publishes again. Lena opens her skill and selects **Publish to org** once more. Sharing with named teammates through the skill's **Share** option behaves differently, because teammates who turn on a skill shared that way get the author's updates.